**Letting Claude drive the spreadsheet analyst setup**

Setup of the assistant-ui spreadsheet analyst for Claude Managed Agents need not be done by hand, since Claude can lead it. From a checkout of anthropics/claude-quickstarts, three commands enter the project, install its packages and start Claude:

```bash
cd managed-agents/assistant-ui
npm install
claude
```

The request to type next is "walk me through setting this up." Claude takes its directions, including gotchas and debugging help, from the project's `skill.md`.